**`relaunchEnforcementHours` with a proxy-only profile**

`relaunchEnforcementHours` is Claude Desktop's relaunch window key. The value set for it in the Enterprise Admin Console is ignored on a device whose managed profile (macOS configuration profile, Windows registry policy, or Linux `/etc/claude-desktop/managed-settings.json`) contains only the network proxy keys. Such a device uses the default of 24 hours. The situation arises on devices that need a network proxy, because the console can't set the proxy keys and they have to remain in the profile.